The learning-output-style plugin adds instructions at the start of each session that encourage Claude to work in two modes. Learning Mode engages the user in active learning by requesting meaningful code contributions at decision points. Explanatory Mode provides educational insights about implementation choices and codebase patterns. The plugin is part of Anthropic's `claude-plugins-official` repository on GitHub.